**Why a casual remark may not stick in a channel's memory**

Mentioning mid-conversation that changes belong in a certain repository doesn't guarantee that Claude will retain it, because the choice of what to save rests with Claude. A rule that must last needs a direct request in the Slack channel, such as:

```text
@Claude remember for this channel: changes go to acme/data-pipeline, never acme/website, and run the lint check before opening any pull request.
```

Asking outright in this way is how an instruction becomes a lasting part of Claude Tag memory.